Every morning, a developer at a crowdfunding platform opens a settings page by hand to see whether Claude gave up on the company's screening server overnight. The security team already runs a SIEM, a system that collects events and raises alerts.

Inference hooks, the Claude Enterprise feature that sends prompts and tool calls to an AI security server for a verdict, publishes the event she needs. When sustained server failures trip its circuit breaker and enforcement stops, the organization's Activity Feed records this activity:

```
inference_hooks_circuit_breaker_tripped
```

If the SIEM ingests the feed, an alert rule on that name replaces the morning check. Recording requires the Compliance API to be enabled for the organization, so she should confirm that first, or the rule will never fire. Administrators are also notified of each trip in the claude.ai notification center.